**What a continuation summary should contain**

After compaction, Claude works from a summary in place of the chat history, so that summary should let it resume at once without duplicating work or repeating mistakes. One workable layout has five parts: Task Overview (core request, success criteria, constraints), Current State (finished work, files, outputs), Important Discoveries (constraints found, decisions, errors, failed approaches), Next Steps (actions, blockers, priority order) and Context to Preserve (preferences, domain details, promises). The Claude Cookbook's manual chat loop in Python (November 2025) asks for these in its `SUMMARY_PROMPT` constant, whose last line reads:

```text
Wrap your summary in <summary></summary> tags.
```